After a week of testing a restaurant menu generator, a developer has had Claude produce dozens of draft PDFs. They never logged the identifiers, and now they want to see what exists and throw away the rejected drafts.

The Files API on Claude Platform covers both jobs. It is the API that downloads documents created by Agent Skills (folders of instructions, scripts and resources that run through the code execution tool), and it also lists and deletes files. In the Anthropic Python SDK, iterating over `client.files.list()` yields all files, each with a `filename` and a `created_at` value. Removing one takes its ID:

```python
client = anthropic.Anthropic()

for file in client.files.list():
    print(f"{file.filename} - {file.created_at}")

file_id = "file_011CNha8iCJcU1wXNR6q4V8w"
client.files.delete(file_id=file_id)
```

The names and creation times help the developer tell early drafts from later ones. Each `client.files.delete` call removes the single file named by `file_id`.